**We license Luminance. If I install the corporate-legal plugin and say "send to Luminance," Claude runs the extraction for us, right?**

That belief is mistaken. The ai-tool-handoff skill in the corporate-legal plugin, from Anthropic's claude-for-legal repository, does not run Luminance or Kira. Its job is to manage the handoff and the QA. On the handoff side, it identifies the batch of documents and generates load instructions or a load request, and on the QA side it reviews the results the tool returns. The extraction itself is run by a human or through the tool's own interface.